**/security-review in Claude Code: it's basically just a SQL injection scanner, right?**

No, SQL injection is one item on a longer list. The `/security-review` command in Claude Code uses a specialized security-focused prompt that checks for common vulnerability patterns. When Anthropic announced the command on August 6, 2025, it named five of them: SQL injection risks, cross-site scripting (XSS) vulnerabilities, authentication and authorization flaws, insecure data handling, and dependency vulnerabilities. Anthropic introduced that list with the word "including," so the five are named examples of the patterns that the prompt checks for.